Why does the admin page show more spend for `CC-4410` than my script does? A developer at an event-planning company on Claude Enterprise asks this after noticing that planners often label standalone chats with an event's code instead of working inside a claude.ai project.

The two totals count different labels. In Usage and Cost Analytics API reports by project tag, only a project's own tags count. A project tag is a label on a claude.ai project, with a key such as `cost_code` and a value. Usage outside a project has no tag value in these reports, even when its chat or session is tagged, so it shows as `null`.

The totals on the claude.ai spend by project or tag page do include chat and session tags. Including those tags in an API report is a separate option. Project tag reports are in beta (header `analytics-usage-cost-2026-08-24`).